**Since it's called a beta, I guessed Amazon Bedrock would only have Resumable Messages for a model or two. How wide is the coverage really?**

Wider than that. On Amazon Bedrock's Messages API, ten models can use Resumable Messages, the beta that pauses a long response and continues it with a resumption token. They are Claude Fable 5.1, Claude Fable 5, Claude Mythos 5.1, Claude Mythos 5, Claude Opus 5.5, Claude Opus 5, Claude Opus 4.8, Claude Sonnet 5.5, Claude Sonnet 5 and Claude Haiku 5.5.

The beta isn't available in AWS GovCloud. Amazon Bedrock (bedrock-runtime) is listed separately and has a different set of models, so don't apply these ten to it.